**Can a subagent's `bash` be disabled mid-session?**

Not through the session. In a Claude Managed Agents (beta) multiagent session that already exists, the enabled tools and permission policies of the other agents are unaffected by an update to the session's tools; you update each of those agents and begin a fresh session. Web access is the exception. Domain restrictions placed on the web tools of the session's own agent are picked up by every other agent at its next turn. The two settings that travel this way are `allowed_domains` and `blocked_domains` (`allowedDomains` and `blockedDomains` in Java and PHP, `AllowedDomains` and `BlockedDomains` in C# and Go).